# Specification: an internal admin screen for Claude API user profiles

**Purpose.** Operations staff need one screen for viewing and editing the Claude Platform user profiles that represent our end customers.

**Access.** The backend reads each customer's `uprof_` ID from our database, where it was saved when the profile was created. Calls to check, update or delete a profile use credentials for the organization that created it, the same ones used at creation.

**Views.** An enforcement action is a restriction or ban that Anthropic has placed on a profile.

1. The customer detail view calls `GET /v1/user_profiles/{id}` to show whether that profile has an open action.
2. The overview lists profiles with both `enforcement_status[]=restricted` and `enforcement_status[]=banned`, which together cover every profile with an open action.

**Displayed fields.** The badge shows `enforcement_status`, a single value summarizing the open actions. The table beneath it shows `enforcement_actions`, which is empty when none are open. Ended actions leave that list, so the "past actions" tab draws on copies we store ourselves. Both fields arrive in create, retrieve, update and list responses. Deployments using Claude Platform on AWS show a notice that the fields don't always report actions there.

**Suspend button.** The handler uses the Python SDK's `client.user_profiles.update()`, passing the ID as the first argument:

```python
client = anthropic.Anthropic()

profile = client.user_profiles.update(
    profile_id,
    external_user_details={"account_status": "suspended"},
    metadata={"trial_cohort": ""},
)

print(profile)
```

This marks the account as suspended and removes the `trial_cohort` key from `metadata`. The screen refreshes its badge from the update response.